### One snippet: live text plus a token count

*Need a start-to-finish Ruby example for the Claude API. Show text as it arrives, then report tokens generated.*

With the Anthropic Ruby SDK, it takes three steps: open the stream, print the text, then fetch the accumulated message (the final message built from the stream) and read its usage.

```ruby
stream = client.messages.stream(
  model: :"claude-opus-5-6",
  max_tokens: 64000,
  messages: [{ role: "user", content: "Write a limerick about tea" }]
)

stream.text.each { |text| print(text) }

message = stream.accumulated_message
puts message.usage.output_tokens
```

Keep the steps in this sequence. The `stream.text` loop has to run before `stream.accumulated_message`, because `stream.text` yields nothing once the stream has been consumed.